A Rakuten product manager, working alone with agents, built FinOps pipelines for cloud finances across multiple public clouds, fetching data from their APIs, creating dashboards from scratch and tailoring views for various stakeholders. Shoko Sakamoto also configured ambient agents, equipped with observability skills, to alert her to anomalies in the products she managed. Yusuke Kaji, General Manager of AI for Business at Rakuten, cited her as a Claude Managed Agents power user whose contributions reach far beyond one specialty or discipline, the kind he calls "Galileo."